**Q: My understanding is that the data side of the Oxford Economics connector for Claude only fetches one indicator at a time and only covers historical figures. Is that accurate?**

No, it does more on both counts. The tool in question is EconomicData, part of the Oxford Economics MCP connector listed in the Claude marketplace. It returns numerical economic data and also forecasts, so it isn't limited to past values. It handles two shapes of request: a single indicator, or a cross-region comparison that sets regions against one another. Written answers based on Oxford Economics reports come from the connector's second tool, EconomicAnalysis.